**Dated budget-tokens thinking configuration on the Claude API**

A dated budget-tokens shape is a legacy way of configuring thinking in a Claude API request. When one was planted in a measured migration, every model current at the time of that test rejected it outright, at the field level, and probes verified the rejection. The configuration had to be re-authored before any comparison between models could run at all. An eval-driven cost search should check request parameters against the current API surface early enough to catch this.